# Client View and Component View Compared: Error Handling in the Zoom Meeting SDK for Web

The Zoom Meeting SDK for Web has two views, and they report failures differently. Client View works through `ZoomMtg`, and Component View works through a `client` object. The patterns below are those shown in the Zoom plugin's error reference in Anthropic's knowledge-work-plugins repository.

| | Client View | Component View |
|---|---|---|
| Catching a failed join | `error` callback in `ZoomMtg.join({ success, error })` | try/catch around `await client.join({...})` |
| Error code | `err.errorCode`, a number such as 3004, 3712 or 4012 | `error.reason`, such as `'WRONG_MEETING_PASSWORD'` |
| Description | `err.errorMessage` | `error.message` |
| Connection event | `onMeetingStatus` | `connection-change` |
| Lost connection | `data.status === 3` | `payload.state === 'Closed'` |
| Detail to log | `data.errorCode` | `payload.reason` |

A wrong password shows the contrast. Client View code switches on the number 3004, while Component View code compares `error.reason` with the string `'WRONG_MEETING_PASSWORD'`. The other two Client View examples are 3712 for an invalid signature and 4012 for a missing OBF token, which authorizes joins to external meetings.

Connection monitoring splits the same way. Client View reports a numeric status, where 1 is connecting, 2 is connected, 3 is disconnected and 4 is reconnecting. Component View reports a state, and `'Closed'` signals a closed connection.

```javascript
// Client View
ZoomMtg.inMeetingServiceListener('onMeetingStatus', (data) => {
  if (data.status === 3) {
    console.error('Disconnected:', data.errorCode);
  }
});

// Component View
client.on('connection-change', (payload) => {
  if (payload.state === 'Closed') {
    console.error('Connection closed:', payload.reason);
  }
});
```